**Q: My understanding is that the Microsoft Ads Optimizer plugin from Automations.app only reads and doesn't write anything. Correct?**

That matches its listing in the Claude marketplace. Microsoft Ads Optimizer includes 11 agent skills, and the listing describes all 11 as read-only. The descriptions of individual skills fit that label: microsoft-ads-budget-bidding evaluates budgets and bidding "without spending money," and microsoft-ads-experiments designs tests "without launching any campaign." The skills' work on Microsoft Advertising (Bing Ads) is described with verbs such as audit, diagnose, draft, review, evaluate and design.